A team that wants its GitHub Actions jobs to call the Claude API with short-lived tokens needs an organization admin to do the setup. The admin works in the Claude Console and follows the guide that matches the team's identity provider, the service that gives a workload a signed token saying what it is. Other providers have their own guides. The feature being configured is Workload Identity Federation (WIF).